Aisha manages Macs for an engineering department, and her packaging system puts the AWS command-line tool in a custom folder. Some machines also hold an older copy that developers installed themselves. She wants Claude to use the company's copy everywhere.

With a named AWS profile, Claude Desktop on 3P with Amazon Bedrock runs `aws sso login` for the user, so it has to find the AWS CLI. It searches the launch environment's `PATH`, the user's login-shell `PATH`, and standard install locations such as `/usr/local/bin` and `/opt/homebrew/bin` on macOS.

The `inferenceBedrockAwsCliPath` key covers both of Aisha's cases: a fleet that installs the CLI somewhere else, and a fleet in which every device should use one specific binary. She sets it to the absolute path of the executable. The in-app configuration window shows this as the optional **AWS CLI path** field.